# Code review: voice dictation settings for Claude Code

**Author's goal:** "I want dictation on in every Claude Code CLI session. I want recording to start instantly, and I want my prompt sent when I let go of the key."

Proposed user settings file:

```json
{
  "voice": {
    "enabled": true,
    "mode": "hold"
  }
}
```

**Comment 1, placement: approved.** Writing the `voice` object in the user settings file is a valid replacement for running `/voice`. Dictation persists across sessions.

**Comment 2, sending: change requested.** Hold mode is push-to-talk, and by default releasing the key only inserts the transcript, then waits for `Enter`. Add `autoSubmit` inside the `voice` object:

```json
{
  "voice": {
    "enabled": true,
    "mode": "hold",
    "autoSubmit": true
  }
}
```

The prompt is now sent on release, provided the transcript has three words or more. "Run the tests" qualifies, while "continue" does not. In shell mode, Claude Code v2.1.333 or later waits for `Enter` even with `autoSubmit` on.

**Comment 3, instant start: not addressed.** Holding `Space` involves a brief warmup before recording begins, and `autoSubmit` does not change that. Two options remove it:

- Rebind the dictation key to a modifier combination such as `meta+k`, which starts recording on the first keypress.
- Switch to tap mode with `/voice tap` or `"mode": "tap"`, where one tap starts recording and another sends.

The author wants to send by releasing a key, so keeping hold mode and rebinding to `meta+k` fits better.